A paralegal on a buy-side team sent the seller a list of requested documents weeks ago. Now she needs to know what actually arrived and what is still missing. That is Step 1 of the diligence-issue-extraction skill in Anthropic's corporate-legal plugin: inventory the virtual data room (VDR). If a VDR MCP for Box, Intralinks or Datasite is connected, Claude is told to pull the index. It maps VDR folders to the categories on the diligence request list and notes gaps, which are request categories with no corresponding VDR content and which need a follow-up request. The skill's sample inventory looks like this:

```markdown
| Request category | VDR folder | Docs | Status |
|---|---|---|---|
| Corporate & Organizational | /01-Corporate | 45 | Reviewed |
| Material Contracts | /02-Contracts | 312 | In progress |
| IP | /03-IP | 89 | Not started |
```